# Choosing which Claude Agent SDK messages to handle

An agent built on the Claude Agent SDK (Python or TypeScript) yields a stream of typed messages, and what the application shows determines which of them it reads.

**The application needs only the outcome.** Handle `ResultMessage`. This message marks the end of the agent loop and holds the final text, the token usage, the cost and the session ID. Read its `subtype` and `is_error` fields together to learn whether the task succeeded, failed or hit a limit. A script that runs an agent and records the answer and its cost belongs in this group.

**The application shows progress.** Handle `AssistantMessage`, which reveals what Claude is doing in each turn and which tools it called. A turn is one pass through the loop, in which Claude produces output and the SDK runs any tools it requested.

**The application displays output in real time.** Handle `StreamEvent`, which contains raw API streaming events such as text deltas and chunks of tool input. These messages are emitted only when partial messages are enabled:

| SDK | Option that enables `StreamEvent` |
| :- | :- |
| Python | `include_partial_messages` |
| TypeScript | `includePartialMessages` |

A `StreamEvent` handler in a program that never sets this option receives nothing.

**The application wants operational signals.** Both SDKs also yield observability events, including rate-limit status and task notifications. They fall outside the five core types (`SystemMessage`, `AssistantMessage`, `UserMessage`, `StreamEvent`, `ResultMessage`), and the loop can be driven without them, so handling them is optional.